The board-minutes skill in Anthropic's corporate-legal plugin follows three rules once matter workspaces, which give each matter its own folder of files, are enabled. It loads the active matter's `matter.md` for matter-specific context and overrides. It writes its outputs to the matter folder at `~/.claude/plugins/config/claude-for-legal/corporate-legal/matters/<matter-slug>/`. And it never reads the files of another matter unless `Cross-matter context` is `on`.